**Mid-conversation system messages on the beta path**

*I've been using `SystemMessageParam` for a while to inject instructions into a running Claude conversation from C#. I'm now moving this code to the SDK's beta path, and I assumed the same class carries over. Does it?*

The beta path has its own type. In the Claude C# SDK, a mid-conversation system message is a `SystemMessageParam` on the regular path and a `BetaSystemMessageParam` on the beta path, so swap the class name when you migrate.

The feature itself is an instruction placed within `Messages`, immediately after a user message, either ending the list or followed by an assistant turn. The top-level `System` parameter is left with the value it already had.